The `sub` (subject) claim in a Kubernetes projected service account token identifies which service account the pod runs as. Claude Workload Identity Federation (WIF) rules match on this claim, which follows a fixed pattern:

```
system:serviceaccount:<namespace>:<service-account>
```

Take a pod in the namespace `inference` whose `serviceAccountName` is `inference-worker`. Its token carries `sub: "system:serviceaccount:inference:inference-worker"`, with the namespace first and the service account name last.